Organization admin is the only role that can create workspaces on Claude Platform. A workspace separates projects, environments, or teams inside an organization while billing and administration stay centralized. Members who hold the organization user or organization developer role can't create one, and they join an additional workspace only after an admin adds them to it.